`server_tool_use`, the block that records a call to a server-side tool such as web search or code execution, serves as the Claude API's cue to resume. When a response ends with `stop_reason: "pause_turn"` and the client appends it to `messages` as an assistant message, the API detects the trailing block of this type and continues automatically. Do not follow the paused response with an extra user message such as "Continue."